A junior developer named Amara inherits a booking application she has never seen. Her first week's list holds a crash report, a small new feature, a branch full of merge conflicts, dozens of lint errors and release notes due Friday.

Every item on that list suits Claude Code, Anthropic's agentic coding tool. To learn the unfamiliar project, she asks questions about how its different parts work together. For the crash, she pastes the error message, and Claude analyzes the codebase to identify and fix the problem. For the feature, she describes what she needs in plain English, and Claude writes the code, runs tests and creates commits.

The tedious remainder can be automated as well. Fixing lint errors, resolving merge conflicts and writing release notes are all tasks she can hand to Claude Code in natural language.